**Leaving the original model untouched**

Exploring design variants in the claude-for-manufacturing plugin must not change the model they start from. Each variant exists as a new document or as a clearly named configuration, and the original stays as it was. The variant manifest contract identifies that original by a document reference, a name and a version, held as `document_ref`, `name` and `version` inside the optional header object `base_model`.

```yaml
base_model:
  document_ref: "fusion://Fairview/BracketUpper/v7"
  name: "Bracket, Upper, 4471"
  version: 7
```